Claude Code usage is excluded from Anthropic's Compliance API in three situations: it is authenticated with a Claude Console Developer API key, it runs through any cloud platform, or it takes place in a Claude Code cloud session. A cloud session is one hosted on cloud infrastructure rather than on the user's machine. There is one carve-out for the third case. The remote session endpoints do return a Claude Code cloud session, but only if it belongs to a project in the new projects experience.